**`set -g allow-passthrough on` in `~/.tmux.conf`**

This tmux setting lets OSC notifications from Claude Code hooks pass through tmux 3.3 or later to the terminal application, from panes that tmux is showing. Add the line to `~/.tmux.conf`:

```text
set -g allow-passthrough on
```

After saving, reload the configuration from a shell:

```bash
tmux source-file ~/.tmux.conf
```

Every program in those panes can then send sequences, not only Claude Code.